**Avoiding a disconnect across Helm and Docker Compose installs**

Imagine one Claude Enterprise MCP tunnel with an install in a Kubernetes cluster through Helm and another on a Docker Compose host, both using the same connect token. If that token is cut off after only the Helm install has moved, the Docker Compose install disconnects, because a tunnel stack install drops when its token is revoked. Move both to the new token first. With no install left on the previous token, an Owner can go ahead and revoke it.